**How usage tiers, rate limits and billing fit together on Claude Platform on AWS**

Claude Platform on AWS is the Anthropic-operated Claude API reached through an AWS account. Although access and invoices come through AWS, rate limits do not. Anthropic manages them directly, and AWS quota systems play no part.

Capacity is organized in usage tiers. A tier is a fixed step that couples a set of rate limits with a monthly spend cap, so an organization that moves up gets both higher rate limits and a higher cap. Every new organization begins on the Start tier. Promotion can happen automatically as the organization builds up a record of paid AWS Marketplace invoices.

A second control sits beside the tier. Ramp limits restrict how quickly an organization's token usage on a given model can grow.

The Claude Console does not reveal the tier through its badge. On the **Rate limits** page, every Claude Platform on AWS organization sees **Custom tier**, regardless of the tier it is really on. A brand-new Start organization and one on a higher tier see the same label.

The invoices that drive automatic promotion come from AWS Marketplace. Usage is expressed in Claude Consumption Units (CCUs), metered every hour, and charged once a month in arrears on the AWS bill. A CCU is a unit of billed usage. CCUs are not prepaid credits, no CCU balance exists to top up or run down, and no commitment is involved.